**Started the `agent-proxy` systemd unit for my self-hosted Agent Proxy. How do I tell it's healthy?**

Two checks on the VM tell you, once the unit is enabled and started. First, query the readiness endpoint, which should return 200 within roughly 30 seconds:

```bash
curl http://127.0.0.1:8081/readyz
```

Second, run Claude Code's `doctor` subcommand for the proxy, and confirm that it passes:

```bash
claude self-hosted-agent-proxy doctor --key-file <path>
```

Run `doctor` as the proxy's account, write out the full path of that account's `claude` in place of the bare command name, and set `<path>` to the file that holds the Agent Proxy key. The proxy is in public beta, and its setup has further checks for the listener and for the hosts that your sessions call.